When a secret stays on your host, some process of yours has to complete each authenticated call for the agent in Claude Managed Agents. The round trip has three parts. An `agent.custom_tool_use` event arrives over the session's SSE stream. If the call is allowed, it is executed with credentials held on the host. The output returns as a `user.custom_tool_result` event through `client.beta.sessions.events.send()` in the TypeScript SDK. The same process that consumes the stream does all of this, and it is called the orchestrator.